**Q: A coworker swears there's a Claude project I can use, but it isn't in my list. Where did it go?**

You may be looking at the wrong tab. The Projects page in Claude, at claude.ai/projects, has three tabs: "Your projects," "Organization" and "Shared with you."

"Your projects" lists the projects that you created, so a coworker's project isn't what that tab is for. "Organization" lists projects that other members have shared with your organization. The third tab is "Shared with you." Whenever you can't find a project, check all three tabs. In your case, start with "Organization" and "Shared with you," since someone else created the project.